**Doc, slides, or dashboard for finance output from Claude**

Claude can deliver the same finance numbers in three formats. A doc fits when a reviewer, such as a controller, will read the explanation closely and edit it. Slides fit when you will present the numbers. A dashboard fits when the team checks the numbers through the close. To switch, change the sentence in your request that asks for a doc; for a dashboard, also name your ledger as the source in place of the export.